# Decision guide: when to turn on `disableSideloadFlags` in Claude Code

An organization with a plugin marketplace allowlist has a gap: a user can pass CLI flags that bypass the allowlist for one run. The managed-only Boolean `disableSideloadFlags` (default `false`, Claude Code v2.1.193 or later) closes it.

```json
{
  "disableSideloadFlags": true
}
```

With this in `managed-settings.json`, match each goal to its setting.

**Block `--plugin-dir`, `--plugin-url`, `--agents` and `--mcp-config`.** The key does this. Claude Code exits at startup with an error that names the flags. Cloud sessions are different and still start.

**Block plugin folders that arrive without a flag.** The key covers two more routes. If `CLAUDE_CODE_PLUGIN_DIRS` names a plugin folder, Claude Code v2.1.280 or later exits at startup, and the error names the variable and says to unset it. If an Agent SDK application passes folders to `reloadPlugins()` in `addPlugins`, on v2.1.301 or later the call returns an error, and the session continues with its existing plugins.

**Keep the VS Code extension working.** Nothing extra is required. A `--mcp-config` made up entirely of in-process `type: "sdk"` entries is still accepted.

**Let an app such as Xcode start Claude Code.** List that app's MCP server in `allowedMcpConfigFlagServers`, which is also a managed setting.

**Control which MCP servers users add.** The key alone is not enough, because `claude mcp add` and `.mcp.json` files continue to work. Set `allowedMcpServers` too for per-server control.